A restaurant group runs one Claude Enterprise organization per brand, and its staff-profile app needs correct captions for two text fields. The developer also wants to know whether a chef who works for two brands needs two copies.

The Compliance API's `GET /v1/compliance/organizations/{org_uuid}/user_preferences` endpoint (beta, Claude Enterprise only, scope `read:compliance_user_data`) returns records of this shape:

```json
{
  "user": {
    "id": "user_01WxYzAbCdEfGhJkMnPqRsTu",
    "email_address": "priya@example.com"
  },
  "conversation_preferences": "Keep answers brief and cite sources.",
  "cowork_global_instructions": null
}
```

`conversation_preferences` is what the member entered under **Instructions for Claude** in claude.ai. `cowork_global_instructions` is their **Global instructions** in Cowork. Those product labels make suitable captions.

One copy is enough. Both values are account-level settings, so the chef's text is identical under every Claude Enterprise organization she belongs to, and the app can store it once per `user.id`.